**I already have an agent. Can someone show the Python from zero to a running session on a cloud sandbox?**

With Claude Managed Agents (beta), it takes two calls. The first defines an environment, which is the sandbox configuration, and the second starts a session that refers to it:

```python
environment = client.beta.environments.create(
    name="python-dev",
    config={
        "type": "cloud",
        "networking": {"type": "limited", "allow_package_managers": True},
    },
)

session = client.beta.sessions.create(
    agent=agent.id,
    environment_id=environment.id,
)
```

Here `agent` is your existing agent. Notice that `environment_id` takes the ID as a string, `environment.id`. Give the environment a `name` that is unique and descriptive, like `python-dev`, so you can tell it apart from your other environments later.